**Retrieve a Message Batch on Claude Platform on AWS**

On Claude Platform on AWS, Retrieve a Message Batch is called with a SigV4-signed request to the host `aws-external-anthropic.$AWS_REGION.api.aws`. The curl command signs the call through `--aws-sigv4`, passes the AWS access key ID and secret access key with `--user`, and sends the session token and the workspace ID as headers.

```bash
curl https://aws-external-anthropic.$AWS_REGION.api.aws/v1/messages/batches/$MESSAGE_BATCH_ID \
    -H 'anthropic-version: 2026-10-21' \
    --aws-sigv4 "aws:amz:$AWS_REGION:aws-external-anthropic" \
    --user "$AWS_ACCESS_KEY_ID:$AWS_SECRET_ACCESS_KEY" \
    -H "x-amz-security-token: $AWS_SESSION_TOKEN" \
    -H "anthropic-workspace-id: $ANTHROPIC_AWS_WORKSPACE_ID"
```